Sofia, a backend developer, is reviewing an add-on package that her teammate wants to use with Claude Code. He says it alters what appears on screen and how the tool behaves, and she can't see how written instructions alone would do that.

The package is a Claude plugin, and the part he describes is a mod. A plugin's skills and commands are instructions Claude follows, but a mod is code. It runs inside Claude Code and can change what Claude Code does and what it shows.

Because it runs code, Sofia decides whether she trusts the mod before adding the plugin. Where it comes from matters. Every version of a plugin listed in the directory gets Anthropic's automated validation and a security scan, while a plugin from a marketplace URL or an uploaded file isn't covered by those checks.